**Q: We've got the Claude for Nonprofits plugin, and honestly I'm not sure where to begin. Should I jump straight into asking for a funder search?**

Do one thing before that: ask Claude to map where your organization keeps its information. That is the recommended first step with the Claude for Nonprofits plugin, a set of skills and connectors for Claude, and the reason is that the plugin's other skills build on that map. Once the map exists, move on to the work you had in mind, whether that means finding funders, preparing proposals and reports, or handling tasks in marketing, hiring, or board support.